The agent ID `cagt_01YcVfxkQb6JRzqk5kF2tNLh` belongs to a reserved Claude Tag test agent that is identical across all organizations. What varies is the prefix in front of it, giving the full form `wimse://identity.anthropic.com/org/<YOUR_ORG_ID>/agent/cagt_01YcVfxkQb6JRzqk5kF2tNLh`. Anyone adapting the Claude Tag gateway sample must swap the placeholder organization ID in the example config's copy for their own organization's ID. The complete value appears in the **Connect a gateway** dialog of Claude Tag admin settings, under the label **Control subject**.